Think of `clear_thinking_20251015` as a dial over the `thinking` blocks left by earlier assistant turns. Turned toward keeping more of them, it maintains reasoning continuity across the conversation. Turned toward clearing them more aggressively, it saves context space. The developer picks the position. This strategy, thinking block clearing, is part of the Claude API's context editing feature, which is in beta and is enabled with the header `context-management-2025-06-27`.